**Decision guide: does the UserTesting plugin for Claude fit your work?**

*Is your role one it was built for?* The plugin's Claude marketplace listing says it was made for designers, product managers, marketers, and researchers, specifically those who need real customer understanding "at AI speed." If you work in one of those four roles, you are in the audience the listing addresses.

*Do you want to handle tests by describing them?* With this plugin, natural language is the means of control. From an AI chat interface you can generate a test plan, configure and launch a test, and retrieve results.

*Do you want to avoid switching tools?* The listing says that connecting UserTesting to your AI workflow lets you build and launch tests and access customer insights without leaving your tools.

*Do you need to know exactly what it exposes?* Ten tools are listed for the plugin. In reverse alphabetical order they are `x_amz_bedrock_agentcore_search`, `ut___workspaces`, `ut___test_summary`, `ut___test_plan`, `ut___test`, `ut___launch_test`, `ut___create_test`, `ut___check_approval_status`, `ut___audiences` and `ut___accounts`. All but `x_amz_bedrock_agentcore_search` begin with `ut___`.

*Putting the answers together.* A marketer who wants a test planned, launched and its results retrieved from the same chat window matches both the audience and the workflow that the UserTesting listing describes.